Initial development took 30-35% of developers' time and was also the phase where the most critical issues emerged. That finding came from mapping a whole software delivery process, ahead of any AI evaluation, to see where time went and where errors were most likely. The engineering team behind it, at Palo Alto Networks, therefore aimed its AI work at early development stages and later chose Claude on Google Cloud. Director of Engineering Gunjan Patel reasoned that bugs found later cost money and reputation and leave customers unhappy.